**Where to set the model when tools run on your hosts**

To choose which Claude model drives a Claude Managed Agents session, configure it on the agent rather than on the environment. Moving tool execution onto your own infrastructure does not shrink the set of choices: any Claude model offered in Managed Agents can be used, for example `claude-fable-5-2` or `claude-sonnet-4-6`. Both points apply to the beta feature called self-hosted sandboxes, which uses an environment of type `self_hosted`.